# Questions and answers: reading Bash rules in Claude Code settings

**I chose "Yes, and don't ask again" at a permission prompt. What does the saved rule look like?**
For a command prefix, the Claude Code permission dialog writes the space-separated wildcard form, the style of `Bash(ls *)`. It doesn't write the `:*` style.

**A teammate's settings contain `Bash(ls:*)`. Is that a different rule?**
No. The `:*` suffix is another way to write a trailing wildcard, and `Bash(ls:*)` matches the same commands as `Bash(ls *)`.

**Can `:*` appear in the middle of a pattern?**
Claude Code recognizes it only at the end. `Bash(git:* push)` treats its colon as a literal character, so git commands won't match it.

**Is `Bash(ls*)` a third spelling of the same rule?**
It is broader. The space before a trailing `*` is part of the rule, so `Bash(ls *)` doesn't match `lsof`, whereas `Bash(ls*)` does.

**What do these settings do?**

```json
{
  "permissions": {
    "allow": [
      "Bash(npm run *)",
      "Bash(git commit *)"
    ],
    "deny": [
      "Bash(git push *)"
    ]
  }
}
```

They let Claude Code run npm scripts and git commits with no prompt, and they make it refuse any command that begins with `git push`.

**Does that deny rule stop every push?**
It doesn't. The rule covers commands starting with `git push`, and a push written another way, for example `git -C . push`, isn't matched.